Why does a piece cost less in a run of 1,000 than in a run of 100? A customer can see the answer when the share of setup cost carried by each unit is displayed at every quantity quoted, and the estimator then has grounds to defend the gap between the prices. For those two reasons, the quote-build skill in Claude for Manufacturing has Claude show each break's per-unit price with its setup contribution in view.